**Q: If I let setup create my Claude Platform MCP tunnel, which workspace does it end up in?**

It lands in whichever workspace the setup component uses. With `ANTHROPIC_WORKSPACE_ID` unset, that is your organization's default workspace.

Set the variable when your Workload Identity Federation rule is scoped to a workspace other than the default:

```bash
export ANTHROPIC_WORKSPACE_ID=wrkspc_...
docker compose run --rm setup
```

The auto-created tunnel is then created in that workspace. If the rule is scoped to the default workspace, you can leave the variable out. Auto-creation happens only with programmatic access and only when `TUNNEL_ID` is unset; MCP tunnels on Claude Platform are in research preview.